**I'm new to MCP. What actually goes over the wire when a tool parameter has `x-mcp-header`? Does the value move out of the body?**

It is copied and stays in the body. Take a Model Context Protocol (MCP) tool named `execute_sql` whose `inputSchema` has an unannotated `query` parameter and defines:

```json
"region": {"type": "string", "x-mcp-header": "Region"}
```

Suppose a Streamable HTTP client (revision 2026-07-28) calls it with these arguments:

```json
{"region": "us-west1", "query": "SELECT * FROM users"}
```

The POST then includes these headers:

```http
Mcp-Method: tools/call
Mcp-Name: execute_sql
Mcp-Param-Region: us-west1
```

The annotation value `Region` fills in the `Mcp-Param-{name}` pattern. Both `region` and `query` remain in the body's `arguments`, and `query` gets no header because it has no annotation.